Ibrahim freelances with his own API key and uses Claude Code inside VS Code. Clients want a rough figure for what each job consumed, so he has been guessing and writing estimates in a spreadsheet.

The VS Code extension shows the real numbers. Claude Code 2.1.277 (September 18, 2026) added the session's cost and token usage to two places: the Account & usage dialog and the session manager. Ibrahim can open either one and copy the session's figures into his records.

The display has a condition. It was added for setups where plan limits do not apply, which are Vertex, Bedrock, Foundry and API key use. His API key qualifies, and so would a client's Bedrock, Vertex or Foundry setup. Someone working under plan limits was outside this change.